How can a person give Claude a Bundle's access in a channel while Claude Tag read-only mode refuses manual attachment of most Claude Tag Bundles to channels? One way is to apply the Bundle across many channels at once with a channel rule. Channel rules aren't among the things that read-only mode covers, so setting one remains possible. The mode accompanies the beta Claude Tag API, which only Claude Enterprise organizations can use.